**How can I tell through the API which connectors are switched on in our Claude Enterprise organization, and what our custom roles may do with each?**

Use three read endpoints of the Admin API's Connectors API:

- `GET /v1/organizations/connectors` lists the organization's connectors.
- `GET /v1/organizations/connectors/{connector_id}` returns one of them.
- `GET /v1/organizations/connectors/{connector_id}/rbac_roles` shows what every custom role allows on that connector.

A connector record tells you whether it's on, which tools it restricts, and who added it. Connectors added by Anthropic are included. `{connector_id}` is the connector's `id`. The API is in beta, excludes organizations with HIPAA readiness enabled, and requires `anthropic-beta: ce-connectors-2026-09-16` on each request. A Compliance Access Key with `read:compliance_org_data` can make these calls while the Compliance API is on.